# How to turn off Claude Desktop auto-update and ship versions yourself

These steps apply to Claude Desktop in a third-party (3P) deployment. After them, your IT team distributes every new version. Air-gapped environments require this setup.

**1. Block automatic updates.** Set `disableAutoUpdates` to `true` wherever you would set `releaseChannel`, the key that selects the release channel. If you manage devices through the admin console, open the **Telemetry & updates** page and turn on the **Block auto-updates** switch. Linux needs a different step: the key doesn't stop updates of the standard package, so turn off Anthropic's apt repository.

**2. Expect some installs to land while the app is open.** With `disableAutoUpdates` set, a running Claude Desktop finds the newer version on the device and shows **Relaunch to update** in its sidebar. A click on it moves the person to the newer version.

**3. Handle each platform.**

- On macOS, schedule the install for a time when Claude Desktop isn't running. If you can't, ask people to quit and reopen the app soon after the install, or to click **Relaunch to update** where it appears. In the meantime, new windows and some features may fail, even though the window already open keeps working.
- On Windows, **Relaunch to update** appears for installs from the `.msix` package. The click closes Claude Desktop, and Windows may then start the newer version. Tell people that if nothing reopens, launching Claude Desktop again brings up the newer version.
- On Linux, the open app shows **Relaunch to update** once `apt` has installed the newer version.